**Q: In Claude Managed Agents, if I leave `version` off a listed subagent, it always tracks the newest version, right?**

No, it gets pinned. In a `predefined_agents` list (the saved agents named under `subagents` or `workflows` in a `multiagent_20261001` block), an entry with no `version` resolves to the referenced agent's latest version at one of two moments: when the listing agent is created, or when an update sends the list.

You can reference an agent by ID in three ways, shown here in Python:

```python
{"type": "agent", "id": agent.id}
{"type": "agent", "id": agent.id, "version": agent.version}
agent.id
```

The second form pins the exact version you choose. The third, a plain ID string, is shorthand for the first. Managed Agents is in beta, and Amazon Bedrock lacks this `multiagent` type.